The spread form `{ ...betaZodTool({...}), eager_input_streaming: true }` is how a Zod tool gets eager input streaming on releases of the Claude API TypeScript SDK (`@anthropic-ai/sdk`) before 0.136.0. It copies the tool object that the beta `betaZodTool` helper returns and adds the flag, which makes the tool's input stream as it is generated. From 0.136.0 on, the flag is passed as an option inside the `betaZodTool` call.

```typescript
// @anthropic-ai/sdk before 0.136.0
const getWeather = {
  ...betaZodTool({
    name: "get_weather",
    description: "Get current weather for a location",
    inputSchema: z.object({ location: z.string() }),
    run: async ({ location }) => `72°F and sunny in ${location}`,
  }),
  eager_input_streaming: true,
};
```